**Q: When is a bigger model worth it in Claude Code?**

Pick one when the problem is genuinely hard. Lydia Hallie's July 7, 2026 article "Choosing a Claude model and effort level in Claude Code" gives subtle bugs, unfamiliar domains and architecture decisions as examples. A larger model also helps when the smaller one is confidently wrong no matter how much context you give it. If Claude had all the pertinent context, clearly tried and still got it wrong, Hallie treats that as a signal to move up.

Ambiguity matters too. According to the article, larger models handle it better, whereas smaller models are more likely to succeed with specific instructions that direct execution.